The layout rules in the initiating-coverage skill's Task 5 reference, in Anthropic's anthropics/financial-services repository, require every page of the initiation report to carry both text and visuals, with a target page density of 60-80%. Charts are to be inserted every 200-300 words. Each one goes immediately after the paragraph that discusses its topic, so charts are interspersed through the text and not grouped at the end. They must also be embedded in the document itself; a reference to a chart does not count.